**Q: How many test calls should I make before I trust a Docker Compose host that just joined our Claude Enterprise MCP tunnel?**

There's no fixed number; you stop when the new host's own log shows the evidence. After `docker compose up -d`, check the connection first. Then test the tunnel with a tool call, and repeat until the `mcp-proxy` log of that particular host shows `request completed` with status `200` or `202`.

Repetition is needed because any connected tunnel client can receive a request. A call can succeed through an install that was already running, which says nothing about the host you added. Watch the log on the added host while you test.